**Finding out what thinking cost**

A line of printed reasoning such as "I need the stock and sales for MUG-7 first." is no measure of the tokens a Claude API request spent on thinking. When a request sets `"display": "summarized"` in its `thinking` parameter, the thinking blocks contain summaries, and reading them leaves the cost unknown. An agent that needs to track its spending on reasoning should rely on the counts the API reports with each response. Those counts are in the `usage` field, which covers both output tokens and thinking tokens.